The Microsoft 365 connector's approval in Microsoft Entra covers the entire Microsoft tenant (the organization in Microsoft Entra), not only the Claude organization. Once a Global Administrator has approved it, anyone in that tenant who has the connector in Claude can connect a work account, on any Claude plan. Administrators who want to choose which people can do so need to limit who can connect.